A crane rental marketplace has a small Python command-line tool for its support engineers. They want to paste in a client's ID and learn where that client stands in Anthropic's review, without opening a browser.

The Anthropic Python SDK covers this for Enterprise Frontier Safeguards (EFS) by retrieving the client's user profile, the per-customer record that Anthropic approves. With the stored ID in `profile_id`, the check is:

```python
client = anthropic.Anthropic()

profile = client.user_profiles.retrieve(profile_id)

print(profile.programs)
```

In the output, the engineers look at `programs.efs.status`, which holds one of three values. `pending` means Anthropic hasn't decided, `active` means approved, and `rejected` means declined or withdrawn. If the tool is later ported to C# or Go, the field is spelled `Programs.Efs.Status`.